# A Claude apps gateway's `code` settings as administrator policy

A Claude apps gateway's `code` settings act as the administrator policy in any Code session of Claude Desktop on third-party (3P) that gets them. In such a session, `parentSettingsBehavior`, the key that decides what happens to Claude Desktop's policy values, defaults to `"merge"`. Administrators should still set the key in those `code` settings rather than rely on the default. The value `"merge"` keeps Claude Desktop's policy values, and `"first-wins"` drops them.